Web search and web fetch are tools that start out disabled in self-hosted Claude Managed Agents. You enable both by turning on the web tools in the server's settings. The inference provider, meaning the service that answers the server's model calls, executes them wherever it offers them. The server itself opens no connection on their behalf.